During a spring clean-up, a newsroom's systems administrator finds two accounts that old scripts used in the paper's Claude organization. She wants to inspect both, change one and shelve the other.

For a single service account, the Claude API beta reference lists three endpoints, each keyed by the account's ID:

```
GET  /v1/organizations/service_accounts/{service_account_id}
POST /v1/organizations/service_accounts/{service_account_id}
POST /v1/organizations/service_accounts/{service_account_id}/archive
```

The `GET` is Get Service Account, which retrieves it. A `POST` to that same path is Update Service Account. Archive Service Account is also a `POST`, with `/archive` added to the end of the path.

All three reject Admin API keys. She needs an OAuth access token with the `org:admin` scope, available from `ant auth login --scope org:admin` or a workload identity federation rule.